InfoTrack's tool list in the Claude marketplace includes, alongside its search and contract tools, three tools named for tasks and one named for a client reference:

```
list_tasks
get_task
cancel_task
clear_client_reference
```

None of these four names carries a double-underscore group prefix such as `asic_mcp__` or `contract_prep__`. The InfoTrack plugin is listed for Australian legal, property and compliance searches.